Picture a password reset request that is urgent, comes from a particular type of customer and is written in another language. Any of those details, or the SLA (service level agreement) involved, might change where the ticket is sent and how highly it is ranked. Factors like these are routing criteria beyond user intent, the customer's purpose in writing, and they belong in the design of an automated ticket routing system built with Claude.